**Architecture, libc and execute permission in an agent container image**

Three properties of the CLI binary deserve a check when a Claude Agent SDK service fails in deployment even though the file is in the image. Is it built for the container's architecture? Does it match the container's libc? Did it keep its execute permission through the image build? A "no" to any of them explains a Claude Code CLI that is present but won't launch.